**Q: Our integration manages outbound calling settings per site in Zoom Phone. What granular scopes should I be looking at?**

Site-level outbound calling uses four scopes built on the resource `site_outbound_calling_rule`, as listed in the granular OAuth scopes reference of the Zoom plugin for Claude (anthropics/knowledge-work-plugins):

```
phone:read:site_outbound_calling_rule
phone:write:site_outbound_calling_rule
phone:update:site_outbound_calling_rule
phone:delete:site_outbound_calling_rule
```

Each string takes an `:admin` or `:master` suffix, giving for instance `phone:delete:site_outbound_calling_rule:master`. The read scope gets a site's outbound calling countries and regions and lists its exception rules. Adding an exception rule falls under write. Changing the countries or regions, or an existing exception rule, falls under update, and deleting an exception rule falls under delete.